`shared/connector-neutrality.md` is the file in Anthropic's small-business plugin that the tax-season-organizer skill cites for treating ledgers as peers. A ledger here is an accounting system such as Xero or QuickBooks. The skill's Connector Query Guide points to that file and tells Claude to use whichever ledger is connected, giving separate query instructions for Xero and for QuickBooks in both quarterly and year-end modes.